**Prompt caching rates on the Pricing page**

Among the figures that the Claude Platform Pricing page lists are the prompt caching rates for Claude models. The page is at https://platform.claude.com/docs/en/about-claude/pricing. No single cache read rate holds for every model: reads cost 10% of the base input price, except 2.5% on Claude Fable 5.2, Claude Mythos 5.2, Claude Fable 5.1 and Claude Mythos 5.1, and 5% on Claude Opus 5.6, Claude Opus 5.5, Claude Sonnet 5.6 and Claude Sonnet 5.5.